A developer building an internal tool on Linux wants a sandboxed command to write only TypeScript files inside a folder named `[WIP] project`. She adds `/work/[WIP] project/**/*.ts` to `allowWrite`, and the rule has no effect.

On Linux, `allowWrite` and `denyWrite` in Anthropic Sandbox Runtime (srt) take no patterns. A pattern beneath a folder whose name contains `*`, `?`, `[` or `]` is skipped there.

Her tool can surface this through:

```ts
SandboxManager.getLinuxGlobPatternWarnings()
```

It names every write entry with those characters that is not marked `"literal": true`, and every read entry whose pattern is skipped. It names them whether or not the entry is also applied as a path, so an entry appearing in that list may still be in effect as a path.